**Adding a second Okta service app to the Claude API**

A team already federates one Okta service app to the Claude API through Workload Identity Federation and now registers another app for a new pipeline. Widening the existing configuration so both apps pass through it is not the recommended route. Each app is handled separately, with its own full Client ID pinned in `subject_prefix`. The new app therefore gets a separate federation rule.